The Any → Security path in the customer-escalation skill of Anthropic's customer-support plugin (anthropics/knowledge-work-plugins repository) lets any support tier go straight to the security team. The skill states: "Security escalations bypass normal tier progression — escalate immediately regardless of your level". It applies to potential data exposure, unauthorized access, a vulnerability report or a compliance concern. The escalation should say what was observed, who or what is potentially affected, which immediate containment steps were taken, and how urgent the matter is judged to be.